**Claude Fable 5.1 and top-level effort changes**

Claude Fable 5.1 is steered less reliably by a change to the request's top-level effort value between requests than by per-message effort. The reason lies in the conversation history: the model wrote its earlier replies at the previous level, and it tends to remain consistent with them. Per-message effort is the Claude API beta that sets the new level with a `system` message instead.